Which credentials need a saved copy before you take self-hosted Claude Managed Agents back to an earlier release? If the deployment uses workload authorization grants, the beta feature that gets agents OAuth access tokens for protected MCP servers, the answer is every active vault credential of type `wag`. Keep the API's record of each one. Because the job covers all active credentials of that type, make the requests as a caller with read access to every vault, for example an `admin`.